# Checklist before sharing a connector-backed Claude Code dashboard

This checklist is for an artifact (a page Claude Code publishes to claude.ai) that pulls live data through MCP connectors. Such calls work on Pro, Max, Ultra, Team, and Enterprise plans with Claude Code v2.1.209 or later.

- **Decide who the audience is.** The page can be shared within your organization or publicly, as far as your plan and organization settings allow. Live data doesn't follow a public link everywhere, though: for a visitor who isn't signed in to claude.ai, or who is outside your organization, connector calls don't run and the live sections are missing.
- **Expect different numbers for different people.** The default is that calls use the viewing account rather than the publishing account, so what each colleague sees depends on what their account can access.
- **Inspect the data if live sharing is on.** With live sharing turned on for a dashboard, the calls you share go through your account. Look at what the dashboard displays before sharing it.
- **Request fallback messages.** Ask Claude to put a message in each live section naming the connector it needs. A colleague who lacks that connection then learns what to connect instead of facing a blank area.
- **Know the organization setting.** An Owner controls **Enable artifact connectors** in admin settings. While it's off, live sections stay empty for viewers in the organization.
- **Match roles to downloads.** If the page has a download control, people in your Team or Enterprise organization can save files from most shared artifacts with just the **Viewer** role. Try **Commenter** in the share dialog for anyone who can't. Outsiders whose only access is a public link can't use the control.